The Qase Test Management plugin, according to its listing on the Claude marketplace, lets users manage six kinds of items in the Qase Test Management Platform. In the listing's order, these are test cases, runs, plans, suites, environments, and milestones. The listing states this in one sentence: "Manage test cases, runs, plans, suites, environments, and milestones."